**Giving every Remote Control session the same settings**

To have one settings file apply to all the sessions that `claude remote-control` starts, Claude Code accepts a path to that file on the command line. Changing the file afterwards has a consequence: new sessions stop starting, and they resume only after a restart of `claude remote-control`. The option that does this is `--settings <file>`, introduced in Claude Code version 2.1.321 and used as `claude remote-control --settings <file>`.